**Q: We already cap spending for our entire Claude organization. Is that the only level, or can I set limits for groups of people too?**

If you're on a Claude Enterprise plan, you can also set spend limits at the group level. These group spend limits are available in addition to the organization-wide limit.

The organization-wide limit is something Owners and Primary Owners of both Team and seat-based Enterprise plans can set. It's a monthly cap on total spending for usage credits, which are what members draw on after reaching their seat's included usage limit, and it controls that total regardless of individual or seat limits.